# Memo to a new teammate: bracketed text in transcripts

You will soon open local session transcripts, which the Compliance API returns for sessions on users' machines, and find messages that begin with text in square brackets. The endpoint is for Claude Enterprise organizations only, and some product coverage is in beta. Here is how to read those messages.

Start with the `provenance` field. Most messages have `provenance: null`, which means verified content captured by the Claude API. The exceptions carry an object with a `type`:

- `synthetic_marker` is a record that the endpoint generated itself.
- `client_asserted` is an assistant message that the client sent as history and that matched no captured response. Its authorship is not verified.
- `content_unavailable` has an empty `content` array, and `provenance.reason` says why.

The first two kinds open with a bracketed explanatory `text` block flagged as truncated. The stand-in for the system prompt looks like this (other fields omitted):

```json
{
  "role": "user",
  "provenance": { "type": "synthetic_marker" },
  "content": [
    { "type": "text", "text": "[system prompt content not shown]", "truncated": true }
  ]
}
```

A marker in the middle of a session can signal that the client rewrote or compacted its history there, and the new content it sent comes next. Two markers appear when the organization has a finite retention period and that new content includes assistant messages. In that case the content through its last assistant message is withheld, the second marker says so, and you see only the later user messages and the remainder of the session.

When you write code against this, count such records as present but unavailable or unverified, never as missing. Let unrecognized `provenance` types and reasons pass through without failing.